**Q: I'm new to Claude for Manufacturing. When the root-cause-capa skill goes looking for patterns behind a quality failure, what does it check?**

The root-cause-capa skill, part of Anthropic's Claude for Manufacturing plugin in the anthropics/claude-plugins-official repository, defines four pattern checks in its reference file `pattern-checks.md`. The first is SPC (statistical process control) drift on the relevant characteristic, meaning the measured value is compared with computed control limits. The second is clustering, which asks whether failures group by something such as material lot, shift or machine. The third is correlation with a maintenance event, such as a service, adjustment or repair shortly before failures began. The fourth is recurrence, which concerns whether the problem has happened before. The skill requires each check to be calculated in code.